Sofia edits product pages for a shoe shop on Horoshop (Хорошоп). Today she has to add a new boot, rename two sandals, mark down last season's sneakers and correct how many pairs sit in each warehouse.

All four jobs fall under manage-catalog, a skill in Store Manager for Horoshop by MakeBox, a plugin from the Claude marketplace. According to the listing, the skill finds and edits Horoshop products and categories. It can create products, and it can change names, prices, old prices, discounts, availability or stock per warehouse, images, stickers and SEO. Sofia describes the edits in chat: a new product for the boot, names for the sandals, discounts for the sneakers, and stock per warehouse for the counts. The plugin's listing states that the seller approves every change.